Turning customer support from a cost center into a strategic advantage is the aim that an Anthropic case study ascribes to one of its customers. A concrete piece of that effort, still in progress when co-founder John Wang described it, was applying large language models (LLMs) to remove language barriers from the delivery of global support. The company pursuing both is Assembled, whose Assist product relies on Claude.